The error code `url_not_in_prior_context` comes back from the Claude API's web fetch tool in two situations. In the first, the requested URL did not appear earlier in the conversation. In the second, it did appear, but only in sources that the tool's optional `url_sources` parameter excludes. The code is delivered inside the tool result:

```json
{
  "type": "web_fetch_tool_result",
  "tool_use_id": "srvtoolu_a93jad",
  "content": {
    "type": "web_fetch_tool_result_error",
    "error_code": "url_not_in_prior_context"
  }
}
```